**A replacement key that never reaches the server**

After replacing her Claude API key, the developer of a crossword clue workshop pastes the new value into `.env` and brings her setup up again, twice. The readiness check of her self-hosted Claude Managed Agents server, running in the development Docker Compose stack, still answers `not_ready` with the `upstream` check in the state `failed`. That state means the Claude API rejected the key it received.

Her terminal still exports the previous key from an unrelated script. When the shell sets `ANTHROPIC_API_KEY`, Compose takes the shell's value over the one in `.env`, so her edit had no effect. She clears the variable and then reapplies the settings:

```bash
unset ANTHROPIC_API_KEY
docker compose up -d
```

She does this in the terminal kept for `docker compose`, where `ANTHROPIC_BASE_URL` doesn't point at `http://127.0.0.1:8400`.